# Troubleshooting: model settings on a new Managed Agents agent

These entries cover the `model` field of the agent returned by `POST /v1/agents` in the Claude API. The endpoint is in beta and needs `managed-agents-2026-04-01` in the `anthropic-beta` header.

**"I sent a model string, but `model` came back as an object."**
The request accepts either a string such as `claude-opus-5-5` or a configuration object, while the response uses `BetaManagedAgentsModelConfig`. Read the model identifier from `model.id`. Beside it sit the settings `effort`, `inference_geo` and `speed`.

**"`effort` has a value that I never set."**
Effort governs how hard Claude works on each inference call. The returned agent always includes it, and when the request omits it, the value is resolved to that model's default at the time the agent is saved. The five levels are `low`, `medium`, `high`, `xhigh` and `max`.

**"Comparing `effort` to the string `high` never matches."**
Each level is returned as an object, for example `{"type": "high"}`, so compare `model.effort.type` instead.

**"`inference_geo` is unset. Where does inference run?"**
This optional string selects the geographic region for model inference. With no value on the agent, requests fall through to the `default_inference_geo` of the workspace, so look there.

**"Creating an agent with `speed` set to `fast` was rejected."**
Only some models support `fast`, and an invalid pairing of model and speed is refused at create time. Pick a model that supports it or use `standard`, the default. Fast mode generates output tokens significantly faster and carries premium pricing.